**Decision guide: which key service and setup path for CMEK?**

With customer-managed encryption keys (CMEK), Anthropic encrypts certain data at rest using a key that you create in your own cloud. The setup path follows from two questions: which Claude product you use, and which service will hold the key.

| Key service or path | Works for |
|---|---|
| AWS KMS | Claude Platform, Claude Enterprise |
| Azure Key Vault | Claude Platform, Claude Enterprise |
| Google Cloud KMS | Claude Platform, Claude Enterprise, Claude Models on Google Cloud (Anthropic managed) |
| Claude Platform on AWS setup (AWS KMS keys) | Organizations whose Claude Console sidebar shows **Account managed by AWS** |

**You use Claude Platform or Claude Enterprise.** All three key services are open to you. On Claude Platform, the Admin API offers an additional way to add an encryption key and attach it.

**You use Claude Models on Google Cloud (Anthropic managed).** Your key belongs in Google Cloud KMS.

**Your key will be in AWS KMS.** Look at the Claude Console sidebar before starting. If it reads **Account managed by AWS**, you are on Claude Platform on AWS. That product also uses AWS KMS keys, but it has its own instructions, distinct from the general AWS KMS setup for Claude Platform and Claude Enterprise.

Settle the choice before attaching anything. An attached key can't be removed, and it can't be replaced with another key.